A usability researcher wants an automated session to rest the pointer over a menu item so that its tooltip appears, with no button pressed. Her colleague asks whether the pointer should also be moved into place before every click. The `mouse_move` action in the computer toolset of the Claude Messages API answers both points. It moves the cursor to a specified (x, y) pixel coordinate, given in the `coordinate` field of `ComputerMouseMoveInput`:

```json
{ "coordinate": [210, 48] }
```

Here x is 210 pixels from the left edge and y is 48 pixels from the top edge. The action's description limits its purpose: "Use this ONLY to hover without clicking; otherwise use a click action directly." The tooltip check fits `mouse_move`. For a click, an action such as `left_click` accepts its own coordinate.